A broadcaster uses a Claude-based captioning service and supplies its own storage and encryption key for safety data. Its only cloud engineer is leaving and is writing handover notes. The draft says "don't delete the bucket" and nothing more, and the successor is known for stripping out access granted to outside companies.

The captioning vendor should ask for a longer note. A customer who supplies its own Enterprise Frontier Safeguards (EFS) bucket on Claude Platform should plan to keep three things:

1. The bucket, in Amazon S3 or Google Cloud Storage.
2. Any key. A key is optional, but the broadcaster has one.
3. Anthropic's access to both the bucket and the key.

The third item is the one that the successor's habit puts at risk. The vendor can't delete the storage destination once the broadcaster's linked workspace has used the bucket.